Marta runs platform security at a logistics company, and she worries that a shell command run by the coding assistant could send project files to an outside host. In Claude Code, Bash and PowerShell commands are one of the paths that can carry session content off a machine, and administrators restrict them through managed settings. Five keys apply: `sandbox.enabled`, `sandbox.failIfUnavailable`, `sandbox.allowUnsandboxedCommands`, `sandbox.network.allowManagedDomainsOnly` and `sandbox.network.allowedDomains`.

To see afterward what happened, Marta collects two OpenTelemetry events from Claude Code. The `tool_decision` event shows whether a tool call was allowed or denied, and `tool_result` covers calls that executed. The command strings themselves are added when `OTEL_LOG_TOOL_DETAILS=1` is set, which she should do only if her collector is approved to hold content as sensitive as the session itself.